**Q: Is there any state I should be persisting on my side, or can I rebuild everything from the session history?**

Keep your own record of the calls that you started. In a Claude Managed Agents (beta) session with async tools, a custom tool call without a result might be one that your code already began before the connection dropped. After reconnecting, check each pending call against your record, and never start a recorded call again. If a database migration call is recorded and still running, send its result when you have it. If the work was lost, send an error result that says the outcome is unknown. Only the calls left after this check get answered as new work.